**`DbUser` and `SecretArn`**

`DbUser` and `SecretArn` are two authentication fields of the Amazon Redshift Data API, covered by the redshift-api skill in Anthropic's claude-tag-plugins repository. `DbUser` obtains temporary credentials via `GetClusterCredentials` and works for provisioned clusters only. `SecretArn` names a Secrets Manager secret containing `{username,password}` and can be used with either target, a provisioned cluster (`ClusterIdentifier`) or a Serverless workgroup (`WorkgroupName`). Two combinations are rejected with `ValidationException`: `ClusterIdentifier` together with `WorkgroupName`, and `DbUser` together with `WorkgroupName`.